**Two `anthropic.messages.create` spans per request in my tracing backend. Which is which?**

Check the span kind or the service. The span that the Claude SDK emits in your process has kind CLIENT and carries your own `service.name`. Its twin comes from the Claude API, delivered through your Console telemetry destination, and has kind SERVER with `service.name` set to `claude-platform`. The name can't separate them, because the API reuses the SDK span's name for a Messages API request.

To match the pair, use `anthropic.request.id`, which has the same value on both. Filtering on `service.name = claude-platform` shows only API spans. API spans exist for the Claude API only, and both OpenTelemetry span sources are in beta, so names and attributes can change.